Starting a Zoom meeting as host through the Zoom Meeting SDK's React Native wrapper calls for a ZAK token. According to the Zoom plugin's start-meeting example in Anthropic's knowledge-work-plugins repository, the wrapper's validation treats the field carrying that token as required for host start. That field is `zoomAccessToken`, passed to `zoom.startMeeting` from the `@zoom/meetingsdk-react-native` package alongside the user name and meeting number.

```tsx
const zoom = useZoom();

await zoom.startMeeting({
  userName: 'host-name',
  meetingNumber: '123456789',
  zoomAccessToken: '<ZAK>',
});
```

Each value above is a placeholder.